`entry.id` is not available on every item in `client.beta.sessions.resources.list(session.id).data`. In the Ruby SDK, that array holds the resources attached to a Claude Managed Agents session (beta), and a memory store entry among them has no ID. Such an entry is recognized by its `type`, which is the Symbol `:memory_store`. Compare against that Symbol before reading the ID.

```ruby
listed = client.beta.sessions.resources.list(session.id)
listed.data.each { |entry| puts "#{entry.id} #{entry.type}" unless entry.type == :memory_store }
```